A reader who wanted the Claude team's own advice on writing prompts, ordered from easy everyday habits to advanced methods for complex projects, could find it gathered in one place on claude.com from November 10, 2025. Anthropic assembled the practices to help people get started and improve their results right away. The piece appeared under the title "Best practices for prompt engineering for 2026."